**Deciding which Claude model should route support tickets**

Ticket routing is a classification job. Claude reads the content of a support ticket and places it in one of a set of predefined categories, which can reflect the issue type, the urgency, the expertise required, or other factors that matter to the team. Picking a model for this work means weighing three things against each other: cost, accuracy, and response time.

*Start with Claude Haiku 5.5.* Its model ID is `claude-haiku-5-5`. Among current Claude models it is both the fastest and the most cost-effective, and at `low` effort it handles simple requests that arrive in high volume, with classification as a typical case. A help desk that sorts incoming messages into three buckets, such as order tracking, refunds, and general support, is a natural fit.

*Consider the larger Claude Sonnet model* if any of these describes the problem:

- Telling categories apart takes deep subject matter expertise.
- The scheme contains a large volume of intent categories.
- Reaching the right label calls for complex reasoning.

Two cases show the split. An online shop whose tickets mostly ask where a parcel is or how to return it has a simple problem, and Claude Haiku 5.5 at `low` effort suits it. A vendor of specialized engineering software, with a long list of intents that only a domain expert could distinguish, meets two of the three conditions above and may opt for Sonnet.